**How many calls does a full group roster take?**

With twelve groups, expect at least one request for the group list and twelve more for members, since membership is fetched group by group. Extra pages add requests, using the same `limit` and `page` parameters as the organization users and roles lists.

```bash
curl --fail-with-body -sS -G \
  "https://api.anthropic.com/v1/compliance/groups/rbac_group_01P9qRsTuVwXyZa2BcDeFgHjK/members" \
  -H "x-api-key: $ANTHROPIC_COMPLIANCE_ACCESS_KEY" \
  -H "anthropic-version: 2026-10-21"
```

That per-group call is the Claude Compliance API's List Compliance Group Members. The IDs of RBAC and SCIM-provisioned groups come from List Compliance Groups (`GET /v1/compliance/groups`), while Get Compliance Group retrieves a single group.